**Producing another contract for the same vendor**

Once a vendor's Master Service Agreement (MSA) exists, a non-disclosure agreement (NDA), a statement of work (SOW) or another vendor document may be needed too. Claude can build it from a template with the vendor details already in use. A request such as "Also generate an NDA from our template at ~/Documents/Templates/NDA-Template.docx and save it in the same folder as the MSA." does the job when sent as a follow-up prompt in the same Cowork session.